A first-year research coordinator at a cardiology clinic has been asked to draft the part of a trial plan that explains what the study wants to learn and how it will measure success. She has a page of loose notes and no idea how to arrange them.

FDA-Clinical-Protocol-Template.md, an asset of the clinical-trial-protocol skill in Anthropic's anthropics/healthcare GitHub repository, gives her a layout. Its Section 3, Objectives and Endpoints, is a table with three columns: Objectives, Endpoints and Justification for Endpoints. The rows run in three tiers: Primary, Secondary and Tertiary/Exploratory. An objective is the scientific question to be answered, and an endpoint is a specific measurement or observation that assesses the intervention's effect.

She sorts each note into a tier, puts the goal beside its measurement, and in the third column follows the instruction that every tier repeats: "Briefly explain why the endpoint(s) were chosen."